**On-call runbook: refusals that reach users of a Java streaming service**

This runbook covers a service that streams Create a Message calls through the beta namespace of the Claude Java SDK with `BetaRefusalFallbackInterceptor` registered. The interceptor is the Java form of client-side refusal fallback (beta). It retries responses with `stop_reason: "refusal"` on an ordered list of fallback entries. Work through these checks when a streamed refusal still gets through.

1. **Did the refusal carry a credit token?** Java retries a streamed refusal only if it has one. A tokenless refusal goes back to the caller whether it arrives before the first output or midway. TypeScript, C#, and Ruby act the same way, while Python, Go, and PHP also retry a tokenless refusal that comes before any output. Inspect the `betas` option, which defaults to `fallback-credit-2026-07-01`. An empty list sends no betas, so refusals have no token.

2. **Did all the fallback requests fail?** One failure doesn't explain the alert. In a stream, the interceptor skips a failed fallback request and hands the token to the following entry. When every entry fails, the caller receives the refusal.

3. **Was a fix placed in an entry field that streaming ignores?** Streamed Java retries read `model` and `speed` from the entry and nothing more. A `thinking` or `output_config` value on the entry has no effect. The middleware doesn't adjust settings for the fallback model, so an unsupported effort level on the original request returns that model's 400 error.

4. **Is there a warning about missing state in the logs?** Requests sent with no `BetaFallbackState` always begin at the requested model. Java logs a single warning about this, as all the SDKs except Go do. Create a state with `BetaFallbackState.create()` and pass it through `RequestOptions.builder().fallbackState(state)`.